**Zoom RTMS without the SDK: the two-connection design**

RTMS is a Zoom protocol that delivers audio, video, transcript, chat and screen share data to an application over WebSockets. The Zoom plugin for Claude, kept in the partner-built folder of the anthropics/knowledge-work-plugins GitHub repository, has an RTMS skill that includes a manual WebSocket example. That example implements the full protocol with no SDK. It is meant for three situations: working in a language that lacks SDK support, meeting custom protocol requirements, and learning how the underlying protocol works.

The protocol requires two WebSocket connections. The signaling WebSocket is the control plane, responsible for the handshake, heartbeat and start/stop. The media WebSocket is the data plane, and it carries audio, video, transcript, chat and share.

In the example the two connections open in a fixed order, and each message is identified by a numeric `msg_type`. Signaling connects first. When its handshake response (`msg_type` 2) arrives with `status_code` 0, the client takes the media address from `msg.media_server.server_urls.all`, opens the second socket and sends DATA_HAND_SHAKE_REQ (`msg_type` 3). A DATA_HAND_SHAKE_RESP (`msg_type` 4) with `status_code` 0 then prompts the client to send CLIENT_READY_ACK (`msg_type` 7) containing `rtms_stream_id`. That acknowledgment travels over the signaling WebSocket, even though the response that triggered it came in on the media one.

The example is JavaScript and depends on three modules and three environment variables:

```javascript
const WebSocket = require('ws');
const crypto = require('crypto');
const express = require('express');

const CLIENT_ID = process.env.ZOOM_CLIENT_ID;
const CLIENT_SECRET = process.env.ZOOM_CLIENT_SECRET;
const SECRET_TOKEN = process.env.ZOOM_SECRET_TOKEN;
```

Its Express server listens on the port given in `PORT` and falls back to 3000.